Running one session on a different model, system prompt or skill set than its agent defines is a decision to make before the session starts. In the Claude Managed Agents beta, a later update reaches just two parts of the agent configuration, `tools` and `mcp_servers`. Departures in `model`, `system` or `skills` go into the creation request through the `agent_with_overrides` form. For example, this Python value for the `agent` argument starts a session with no skills:

```python
agent={"type": "agent_with_overrides", "id": agent.id, "skills": []}
```